**Why whitespace matters when editing through the example MCP server**

An exact match, spaces included, is needed to change text in the Claude Academy example server for version 1 of the MCP Python SDK. The requirement comes from Python's built-in string `replace` method, which performs the edit and writes the result back into the in-memory `docs` dictionary:

```python
docs[doc_id] = docs[doc_id].replace(old_str, new_str)
```

Here `doc_id` identifies the document, `old_str` is the text to find and `new_str` is its replacement. These three parameters belong to the tool named `edit_document`.